**Someone told me GitHub Actions federation with Claude can only be configured through API calls. Isn't there a guided option?**

A guided wizard exists in the Claude Console. Open the Workload identity page at `platform.claude.com/keys/workload-identity`, click **Connect workload**, and select the **GitHub Actions** tile. From there the wizard takes you through registering the issuer, creating a service account and creating a federation rule, and it creates those resources for you.

The Admin API is the other route for setting up Workload Identity Federation. The issuer and rule values are identical on both paths. For instance, the issuer uses the URL `https://token.actions.githubusercontent.com` with `"jwks": { "type": "discovery" }`, whether you type that into the wizard or send it to the Admin API.